A project on Google Cloud's Agent Platform can have Enterprise Frontier Safeguards (EFS, in beta) set up, with Cloud Storage buckets holding encrypted copies of covered prompts and responses, and still have one gap to note. Whenever it sends requests to Claude Models on Google Cloud (Google managed), those requests are not covered by Access Transparency.